A link can open a new Claude Code session in the Claude mobile app (iOS or Android) with a GitHub repository already chosen, for an account with access to Claude Code. The repository is written as owner/name, URL-encoded, and letter case doesn't matter, so `anthropics%2Fclaude-code` and `Anthropics%2FClaude-Code` refer to the same one. A repository missing from the person's connected GitHub account is not selected, because the app ignores the value. This is the job of the optional `repo` parameter on `claude://code/new`.